**Will Claude Code usage from a personal plan train future Claude models?**

Whether data from a Claude Code session feeds into new Claude models depends, for individual subscribers, on one choice the account holder makes. If the user has allowed their data to be used for model improvement, Anthropic will train on it, and Claude Code activity under that account is included. This choice is the consumer data training setting, offered to users of the four consumer plans: Free, Pro, Max, and Ultra.